**Q: Okay, so Anthropic says Clio anonymizes everything. Did anybody actually check that, or is it just how the thing is supposed to work?**

Anthropic reports that it checked. It has conducted extensive testing, auditing and benchmarking of Clio, its system for aggregated, privacy-preserving usage analysis, to validate that Clio's outputs contain no identifiable private information. The validation has a scope: it applies when Clio is used for research purposes or to analyze product usage in aggregate. "Everything" is too broad, because the different version of Clio used to improve Anthropic's safety systems produces results that can be linked back to individual accounts. For the privacy evaluations in detail, Anthropic points readers to its Clio research paper.